# How to write a raw video delegate for the Zoom Video SDK on Windows

These steps follow the `RawVideoCapture` class from the partner-built Zoom plugin in Anthropic's knowledge-work-plugins repository. The class receives raw YUV420 frames and saves them to disk.

**1. Declare the class.** Include the two SDK headers, apply the namespace macro and inherit from the pipe's delegate interface. The header, shortened to those parts, reads:

```cpp
#include "zoom_video_sdk_interface.h"
#include "zoom_sdk_raw_data_def.h"

USING_ZOOM_VIDEO_SDK_NAMESPACE

class RawVideoCapture : public IZoomVideoSDKRawDataPipeDelegate {
public:
    void onRawDataFrameReceived(YUVRawDataI420* data) override;
    void onRawDataStatusChanged(RawDataStatus status) override;
};
```

**2. Open the output file** in the constructor with `std::ios::binary`.

**3. Handle each frame.** In `onRawDataFrameReceived`, return at once if `data` is null, then lock a `std::mutex`. Compare the values from `GetStreamWidth()` and `GetStreamHeight()` with the stored width and height to notice a change of resolution. Set `ySize = width * height` and `uvSize = ySize / 4`, and write the three image planes in the order Y, U, V.

**4. Handle status changes.** The SDK passes a `RawDataStatus` to `onRawDataStatusChanged`. The example reads `RawData_On` as a start and every other value as a stop:

```cpp
if (status == RawData_On) {
    std::cout << "Raw data started" << std::endl;
} else {
    std::cout << "Raw data stopped" << std::endl;
}
```

**5. Connect the delegate.** Obtain a user's pipe with `GetVideoPipe()` and call `subscribe(resolution, delegate)` with the new object as the delegate. Frames then reach `onRawDataFrameReceived`, where `GetYBuffer()`, `GetUBuffer()` and `GetVBuffer()` expose the data.